Rogo, which operates an AI platform for financial firms, scores each step of a task in its BigFinance Bench benchmark, not only the final answer. Doing so gives Rogo a clearer picture of a model's actual performance. Alex Wang, Applied AI at Rogo, explained the reasoning: "A wrong answer with a clean derivation gets fixed in a minute, while a right answer with no derivation cannot be trusted and so cannot be used."